**The Claude Tag form wants a "Client ID", a "Client secret" and a "Token URL", but my Salesforce app doesn't use those names anywhere. What goes where?**

Salesforce labels the first two values differently. In the Claude Tag Salesforce connect form, fill the fields like this:

| Field | What to enter |
| :- | :- |
| Client ID | The app's Consumer Key |
| Client secret | The app's Consumer Secret |
| Token URL | Your org's token endpoint |

The Consumer Key is on the app's **Settings** tab in Salesforce. The token endpoint is built on your org's My Domain host and has this shape:

```text
https://yourcompany.my.salesforce.com/services/oauth2/token
```

Replace `yourcompany.my.salesforce.com` with your own My Domain host, which is also the value for the form's Allowed websites field.